**Where do attached files land in the sandbox, and how do results come back out?**

*I want my agent on a self-hosted Claude Managed Agents server to process a spreadsheet and give me a cleaned version. Can it just overwrite the input?*

It can't, because the input is read-only. With the Files API (in preview on self-hosted servers) and sandbox copying active, a file that you attach as a session resource shows up in the sandbox under `/mnt/session/uploads`, where the agent can read it but not change it.

Results go to a separate place. Whatever files the agent writes under `/mnt/session/outputs` can be downloaded by clients. Your server tells the agent about that outputs directory itself. For your spreadsheet, the agent reads the original from `/mnt/session/uploads`, writes the cleaned version under `/mnt/session/outputs`, and your client downloads it.